**Shouldn't I start the Claude Managed Agents tool loop first and send the user's prompt afterwards, so nothing gets missed?**

No, the order is the opposite for Anthropic's TypeScript reference custom tool loop, the client code that answers a session's tool calls. Send the `user.message` event first, then start the loop. Nothing is lost, because the loop reads the session's history when it starts. If you start it too early and the last turn in that history is already over, it concludes there is no work and ends at once.

The loop's other precondition is the SDK version. It needs `@anthropic-ai/sdk` 1.19.0 or later, because 1.19.0 is the first version with permission policies on custom tools.